# How to Send a First Message to Claude from Ruby

These steps take a Ruby project to its first Claude API call with the Anthropic SDK for Ruby.

**1. Declare the dependency.** A Gemfile lists the gems (Ruby libraries) that an application uses. Add the SDK to it:

```ruby
gem "anthropic", "~> 2.25.0"
```

**2. Load the library.** Begin the script with two lines in this order: `require "bundler/setup"`, then `require "anthropic"`.

**3. Build a client.** The client is the object that makes requests to the Claude API. Construct one with `Anthropic::Client.new`, which accepts an `api_key` keyword argument.

**4. Make the request.** Call `messages.create` on the client and pass three keyword arguments: `max_tokens`, `messages` and `model`.

**5. Read the reply.** The call returns a message object, and Claude's answer is in its `content`.

Put together, the script looks like this:

```ruby
require "bundler/setup"
require "anthropic"

anthropic = Anthropic::Client.new(
  api_key: ENV["ANTHROPIC_API_KEY"] # This is the default and can be omitted
)

message = anthropic.messages.create(
  max_tokens: 1024,
  messages: [{role: "user", content: "Hello, Claude"}],
  model: Anthropic::Model::CLAUDE_OPUS_5_6
)

puts(message.content)
```

Here `anthropic` is a local variable that holds the client, `message` holds the response, and `puts(message.content)` prints what came back. To ask something else, replace `"Hello, Claude"` with your own text and leave the rest of the call as it is.